**`resources` in Create Session (Claude Managed Agents on Amazon Bedrock, beta)**

The optional `resources` array on `POST /anthropic/v1/sessions` lists resources for the session's sandbox, where the session's built-in tools run. It accepts four kinds of entry. A `memory_store` entry attaches a memory store, `s3_mount` mounts an S3 folder, `s3_object` copies one S3 file, and `sandbox_path` points to a folder or file that the sandbox already holds. The array takes at most 8 `memory_store` entries and 20 entries of the other types together. Null is treated as absent.